**Why earlier chats stay visible in the product**

Someone who opens Claude and sees past prompts and conversations is looking at data that the product keeps so that a history is available to view. This is how Anthropic's Claude Team plan and Claude Enterprise plan work while they are in use. The chats on display can be deleted from view by the user, and they are not the only data kept, since Anthropic's backend systems retain data as well.